`progressToken` is a value that an MCP client sends in a request's `_meta`, and the server emits progress notifications against it during long-running tools. With no token, the server silently skips them. The `build-mcp-server` skill's server-capabilities reference shows the TypeScript handler:

```typescript
async (args, extra) => {
  const token = extra._meta?.progressToken;
  for (let i = 0; i < 100; i++) {
    if (token !== undefined) {
      await extra.sendNotification({
        method: "notifications/progress",
        params: { progressToken: token, progress: i, total: 100, message: `Step ${i}` },
      });
    }
    await doStep(i);
  }
  return { content: [{ type: "text", text: "Done" }] };
}
```

Python uses `await ctx.report_progress(progress=i, total=100, message=...)`.